**Q: A planning pass before execution sounds like pure overhead to me. When is plan mode in the Claude Agent SDK worth using?**

It's worth using for complex tasks. Plan mode, enabled with `permission_mode="plan"`, has the agent produce a detailed execution plan without modifying files, running commands or making changes. Planning upfront reduces errors, lets people review the approach and improves coordination. The plan also gives the agent a thread to follow throughout execution once the planning phase is over.

A chief of staff agent given a multi-step strategic task, for example, can lay out its steps for review first. As of the Claude Cookbook's chief of staff agent notebook (September 12, 2025), plan mode wasn't yet fully adapted for headless SDK applications.